**Scheduled task status in Claude Code on the web**

Scheduled task status in Claude Code on the web became more detailed in Claude Code 2.1.334. The task list can say that a cloud task's last run failed, didn't run or needs input. The History view can also say why a run failed. Anthropic lists this as an improvement in the changelog of its anthropics/claude-code repository.